A product manager has been asked to compare AI models for an in-app assistant, and he needs to decide what "good" should mean before he starts. Qonto's definition, described in Anthropic's case study, was tied to the jobs its financial admin agents actually do. Performance meant three things: pulling accurate answers out of a customer's transaction data, calling Qonto's systems to prepare a transfer or draft an invoice, and responding fast enough for a conversation inside the app. Qonto ran its agents' complex missions on Claude Opus 4.5 and Sonnet and accessed them through Amazon Bedrock. According to the case study, Claude also stood out for how well it integrates with Amazon Bedrock, from structured outputs and prompt caching to quota management.